**Q: Okay, this looks like a bug. Our Claude Tag active users came back higher than our total daily actives, and even higher than the number of seats we've assigned. How can that happen?**

That result is expected. In Get Activity Summaries (`GET /v1/organizations/analytics/summaries`, for Claude Enterprise organizations), the fields `claude_tag_daily_active_user_count`, `claude_tag_weekly_active_user_count` and `claude_tag_monthly_active_user_count` count distinct Slack users, and that includes people who have not linked a Claude account. Because unlinked Slack users are counted, these numbers can exceed both `daily_active_user_count` (users with token consumption that day) and `assigned_seat_count` (seats currently assigned to members). Do not treat either of those two fields as an upper bound on the Claude Tag counts.